Several hundred analysts at Imani's agency are waiting to use Claude in their spreadsheets and slide decks. She worries that if something fails on the standard laptop image, the help desk will be flooded on day one.

The deployment flow for the Claude for Microsoft 365 add-in, which is in early access in Claude for Government, lets her start small. After she uploads the manifest (the XML file that tells Office where to load the add-in), the **Configure add-in** page of the Microsoft 365 admin center offers three audiences: **Everyone**, **Specific users/groups**, or **Just me**. Picking **Just me** or a small group first lets Imani check that the add-in works on a representative device before a wider rollout. She can change who has the add-in later by managing it in the admin center.